**Q: I'm new to the Zoom Meeting SDK. I called `StartRawRecording()`, it returned success, and I figured a recording file would show up on disk. Where does it get saved?**

It isn't saved anywhere, because that method writes no file. The Meeting SDK Bot (Linux) guide in the partner-built Zoom plugin (anthropics/knowledge-work-plugins repository) flags this as important: "`StartRawRecording()` does NOT create a file. It enables access to raw audio/video data streams." After the call succeeds, the bot subscribes to those streams and receives PCM audio and YUV420 video frames. Persisting a recording once that raw data arrives is your job as the developer. If you want Zoom-hosted MP4, M4A or transcript files instead, the guide points to Zoom-managed cloud recording as the alternative.